Daily or weekly emails carrying new results are an option for a seller who wants to keep following a search of US state and local government data. The search is saved as an alert, and new results arrive by email on one of those two schedules. A paid plan is needed, because alerts are not in the free plan. The Claude marketplace listing with this alert feature is Civic IQ.